At what point does a patient stop a study drug for good instead of pausing it? A medical monitor reviewing a draft wants that line written down so every site applies it the same way. The clinical-trial-protocol skill in Anthropic's anthropics/healthcare repository gives Claude five permanent discontinuation criteria for protocol Section 6.2, Dose Modifications, which is written out only for drugs that need dose changes. The first is Grade 4 toxicity recurring after a dose reduction. The second is inability to tolerate the lowest dose level. The third is specific life-threatening toxicities, which the protocol must list. The fourth is toxicity that fails to resolve within the maximum hold period, meaning the longest the drug may be paused, for which the skill's example is 4 weeks. The fifth is a decision by the participant or the investigator.